A policy lead at an ad network, Sofia, asks what last quarter's approved ads would look like under a stricter draft policy. Her engineer assumes that every ad must go through a model again.

With the pipeline from the Claude Cookbook guide "Content policy enforcement with Claude", re-evaluating stored extractions against a new ruleset version or a what-if scenario is free, because the rule engine never calls a model. There is one exception. If a new rule adds a derived field (a model-judged field such as `signup_bonus_over_1000`) that the earlier extraction lacks, the content must be re-extracted first. In the guide's Python helpers:

```python
fields_v2 = extract_fields(submission, schema, active_v2["derived_fields"], image_path=img_path)
verdict = evaluate(
    active_v2["rules"],
    fields_v2,
    {"country": "US", "state": "NJ", "channel": "display", "advertiser_tier": "managed"},
)
print(verdict.explain())
```